A `User-Agent` header identifies an integration to Anthropic when it calls the Claude Code Analytics API, and setting one helps Anthropic understand usage patterns. It is a recommendation for anyone building an integration, and the basic requests to this Admin API endpoint work without a custom value. The suggested form has an application name, a version and a URL in parentheses:

```text
User-Agent: YourApp/1.0.0 (https://example.com)
```